A participant who gets stuck on a TODO in the Deal Desk workshop (Claude Managed Agents, from Anthropic's `cwc-workshops` repository) can check the finished version at any time:

```bash
diff -ru starter/app/api solution/app/api
```

The diff covers only `app/api/` because the route handlers there are the sole difference between two otherwise identical Next.js apps. The app with stubbed handlers, but with its UI, event reducer and provisioning complete, is `starter/`. The one with the handlers filled in as a reference is `solution/`.